**Two kinds of overlap in our stack: one service has a library tracing the Claude client, another has HTTP instrumentation sending trace headers. Same fix for both?**

No, the Anthropic SDK has a separate OpenTelemetry switch for each case. In the service where another library already traces the SDK, turn spans off for that client alone. In Python:

```python
quiet_client = Anthropic(open_telemetry=False)
```

The second service needs a narrower change. Since its HTTP client instrumentation already sends trace context and baggage headers, turn off `propagation`, for example with `ANTHROPIC_OPEN_TELEMETRY_PROPAGATION=false`. The SDK then stops adding those headers to requests but goes on emitting spans, so you keep your view of each call. If that second service is written in C#, this route is closed: `propagation` exists in every SDK except C#.